# Post-incident review: the tutor that switched subjects too early

**Context.** A team tested Claude Opus 5.6 (`claude-opus-5-6`) for a tutoring app by pointing its OpenAI Python client at Anthropic's OpenAI SDK compatibility layer, which accepts Chat Completions requests and is meant mainly for testing and comparing models. The app changes subject mid-lesson by inserting a new instruction.

```python
messages = [
    {"role": "system", "content": "Teach fractions."},
    {"role": "user", "name": "mira", "content": "What is 1/2 + 1/4?"},
    {"role": "assistant", "content": "3/4."},
    {"role": "developer", "content": "Now teach decimals."},
    {"role": "user", "name": "tomas", "content": "Ready."},
]
```

**Cause 1: instruction order was lost.** OpenAI's API lets `system` and `developer` messages sit anywhere in a chat. The layer collects them all, joins them with one `\n`, and sends the result as the top-level `system` field before every message. Claude received `Teach fractions.\nNow teach decimals.` at the very start.

**Cause 2: student names never arrived.** The `name` field is ignored on `developer`, `system`, `user` and `tool` messages, so `mira` and `tomas` had no effect. A `function` message must carry `name`, yet that value is ignored as well.

**Ruled out: content format.** String `content` is valid on `user`, `assistant`, `tool` and `function` messages, and the first three also take arrays of `text` parts. On `assistant` turns, the `refusal` and `audio` fields and `refusal` content parts are ignored.

**Actions.**
1. Write the student's name into the message text.
2. Use mid-conversation system messages in the native Claude API for subject changes.
3. Rework the lesson prompt with Anthropic's Prompting best practices guide, since months of adjustment have probably tuned it to OpenAI specifically.